A choice among models, styles or aspect ratios is easier for a user when every tradeoff is visible at a glance, and easier for Claude when the reply comes back structured enough to route from. The QuickDesign skill in anthropics/claude-plugins-community therefore sends such either-or gates, including "regenerate vs proceed", through the `AskUserQuestion` tool and not through prose. Typed answers remain for open-ended review like "does this banana edit look right?". Any recommendation is listed first and its label ends in `(Recommended)`, a convention the skill attributes to the tool itself.